**"Button clicks not triggering webhooks"**

"Button clicks not triggering webhooks" is an issue in the Team Chat troubleshooting guide of the Zoom plugin for Claude, part of Anthropic's knowledge-work-plugins repository. The guide answers it with a four-item checklist. The webhook handler should have an `interactive_message_actions` case, the Bot Endpoint URL should be configured correctly, the server should respond with status 200, and webhook signature verification should be passing.